**Q: Month-end is coming up. Marketing, Legal and Ops each pay for their own claude.ai projects. Do I need one report for project spend and a separate lookup for cost codes?**

One report covers both. On Claude Enterprise, the Usage and Cost Analytics API can group a report by project and by project tag at the same time (a beta feature), which gives you last month's spend for each project next to that project's cost code.

The cost code gets there through a project tag. That's a label your organization attaches to a claude.ai project, and it has two parts: a tag key and a value. With the key `cost_code` and the value `CC-4410` on a project, the usage that the project incurs while it carries that value is reported under `CC-4410`.